People who keep their legal work in Mitratech TeamConnect can find information, summarize matters and take action on that work from inside Claude. The TeamConnect material covered is matters, invoices, approvals and records. The Claude marketplace plugin that provides this is called Mitratech Legal, and it works by connecting Claude to the Mitratech Legal Platform with ARIES™.